Lena runs operations at a design agency. New Claude threads in a client project's Slack channel start on a different model than last week, and she wants to learn whether the project lead touched the setting and what he entered.

The project lead is a Claude Tag channel manager, meaning he configures the channels assigned to him. The organization's audit log, read through the Compliance API, records which settings a channel manager saved from the channel's Configure page, such as the default model, repositories, or channel instructions. It records which fields changed, not the values entered, so Lena can see that the default model was saved but not which model was picked.

The same log records when a channel is assigned to a channel manager role or removed from it. Each such entry carries the role and the number of channels before and after.